Picture a Claude Managed Agents session in which the agent first edits a script and then looks something up online. The lookup is handled on Anthropic's servers no matter how the environment is set up, because `web_search` and `web_fetch` always run there. The edit is different. Anthropic performs it on the session's container when the environment type is `cloud`, and the developer's own worker supplies and runs the file and bash tools when the type is `self_hosted`. All of these tools belong to `agent_toolset_20260401`.